**Q: We've had custom skills running with Claude for a while, and I'd like responses to come back quicker. Is there any kind of caching that applies to skills?**

Yes. Among its performance tips for custom skills, the Claude Cookbook names caching as the strategy aimed at faster responses, and the way to implement it is to reuse skill containers.

The Cookbook's other optimization strategies have different targets, so pick by symptom. Minimal SKILL.md frontmatter speeds up skill discovery, lazy loading (referencing files only when needed) reduces token usage, and combining skills instead of building a mega-skill avoids duplication. For response speed specifically, container reuse is the recommendation.